One check stays red no matter what Tomás does. He maintains reusable instructions that help an agent build lesson plans for his school, and this check fails when the agent has his instructions and also when it works without them.

In the eval workflow for Agent Skills, such a check is an assertion, a verifiable statement about the output that is graded PASS or FAIL. An assertion that always fails both with and without the skill needs investigating, and there are three possible explanations. The assertion may be broken because it asks for something the model can't do. The test case may be too hard. Or the assertion may be checking for the wrong thing. Tomás should work out which applies and fix it before the next iteration, meaning the next full pass through the eval loop.